**Q: I prototyped a desktop agent with the Python SDK's computer toolset and Claude Sonnet 5.6 on the Claude API. Production has to run on Amazon Bedrock. Can the model stay the same?**

You'll need a different one, since Claude Sonnet 5.6 isn't listed for the toolsets on Amazon Bedrock. Claude Opus 5.6, Claude Fable 5.2 and Claude Mythos 5.2 are missing there too.

Bedrock supports the browser and computer use SDK toolsets in beta, through the Messages API, on ten models. In the Sonnet family, those are Claude Sonnet 5.5 and Claude Sonnet 5. The rest are Claude Opus 5.5, Claude Opus 5, Claude Opus 4.8, Claude Haiku 5.5, Claude Fable 5.1, Claude Fable 5, Claude Mythos 5.1 and Claude Mythos 5.